**Q: Our chat UI just sits there while Claude works on a hard question. Could I show users something of its reasoning first, then the reply?**

You can stream thinking summaries from the Claude API. Set `display` to `"summarized"` in the `thinking` field, stream the response, show the summary as it arrives, and then show the answer. Select blocks by `type`: the summary belongs to `thinking` blocks, and the answer is in `text` blocks.

Timing depends on the model. Claude Opus 5.6 and Claude Sonnet 5.6 deliver each summary only once the reasoning has ended, and no request setting alters this, so leave the stream open. To fill that wait, stream an estimated token count, or request thinking titles instead of summaries. Both options are in beta.